**Q: Our research channel keeps hitting blocked sites in Claude Tag, and I've added a dozen domains by hand. Is there something broader?**

Yes, look at the channel's environment. In Claude Tag, an environment is the sandboxed compute configuration that a Slack channel's sessions run in, and each one has a network access setting of its own. Domain entries open up hosts one by one, which is why you keep adding them. When a channel's work needs a larger share of the web, that environment-level setting is where you grant the wider access. It won't help where Claude runs with channel-only access, such as a Slack Connect channel, because an environment set on a scope doesn't apply there.